A rejected or deferred playbook proposal should leave the team's practice profile untouched in Anthropic's Commercial Counsel plugin. Claude is told to record the attorney's decision in a log and to make no edit to `~/.claude/plugins/config/claude-for-legal/commercial-legal/CLAUDE.md`. The rule comes from the `review-proposals` skill, which belongs to the `commercial-legal` plugin in the GitHub repository anthropics/claude-for-legal.